# Design note: Auto mode controls on third-party deployments of Claude Desktop

Auto mode is a permission mode for Cowork tasks and Code sessions in Claude Desktop, with a check of its own on actions. Version 5.1231.0 (2026-11-10) changed it in three places for third-party (3P) deployments and added a way to spot policy conflicts.

**Turning it off stopped needing a restart.** Setting `autoModeEnabled` to `false` through device management took effect at the app's next configuration check, which runs every 10 minutes by default. At that point, running Cowork tasks and Code sessions left Auto mode and said so. WSL sessions were the exception.

**Shell commands in Cowork waited for the check.** A Cowork task in Auto mode now paused for Auto mode's check before each shell command. The cost was usually one more request to the provider. A command did not run if the check blocked it, and it also did not run if it could not be checked.

**Dev servers on Windows needed approval.** Under an organization's configuration, Code sessions on Windows began asking before starting a project's dev server in the Auto and Bypass permission modes. This matched the behavior on macOS and Linux.

**Overridden policy became visible.** Other Claude Code managed settings on a computer can override the desktop app's policy there. The release added a warning for that case in three places: the diagnostic report showed it together with the fix, local Code sessions showed a notice, and the organization's OTLP collector (its OpenTelemetry receiver) got an event.